**The exception to the bucket-delay risk**

Between selecting a bucket for Enterprise Frontier Safeguards (beta, Claude Platform) and that selection taking effect, a workspace's encrypted prompts, responses and model reasoning might land in Anthropic-managed storage. In one case, Anthropic's retention during the gap stays within what the workspace's earlier arrangement allowed. The workspace must already exist, and the bucket must be its first, selected while turning the feature on. It must also be on Legacy Zero Data Retention, shown in the Claude Console as **Legacy ZDR**.